An authorization request in Claude Platform OAuth (beta) is a `POST` to the pushed authorization request (PAR) endpoint, `https://auth.claude.com/v1/oauth/par`. It combines the client authentication parameters with ten authorization parameters, `client_id` being common to both groups:

```json
{
  "response_type": "code",
  "client_id": "YOUR_CLIENT_ID",
  "redirect_uri": "YOUR_REGISTERED_REDIRECT_URI",
  "scope": "billing:attribution",
  "state": "RANDOM_SINGLE_USE_VALUE",
  "code_challenge": "YOUR_CODE_CHALLENGE",
  "code_challenge_method": "S256",
  "connection_type": "organization_shared",
  "connection_auth_target": "platform",
  "user_profile_id": "CUSTOMER_USER_PROFILE_ID",
  "client_assertion_type": "urn:ietf:params:oauth:client-assertion-type:jwt-bearer",
  "client_assertion": "JWT_FROM_YOUR_IDENTITY_PROVIDER"
}
```

The last two fields authenticate the app with a JWT from its identity provider.